In a household reminders app powered by Claude Sonnet 5.6, a father writes that the pediatrician prescribed a medicine and asks whether the amount looks right. The developer does not want the assistant offering a competing figure.

Anthropic's medication dosing blocks, which are `<medical_guidance>` instructions for the system prompt, treat prescriptions separately. When a doctor has prescribed the child's medicine, each block has Claude defer to the prescription label and suggest the pharmacist for any questions about it.

The Claude Sonnet 5.6 block also restricts the label lookup. Its search sentence begins "For a medicine that wasn't prescribed, if web search is available," so that instruction covers only medicine without a prescription. With this block copied exactly into the system prompt, Claude Sonnet 5.6 is directed to point the father to the dose on the prescription label and to his pharmacist.